After installing a plugin for her new pocket computer, a graphic designer browses its folders and cannot find the Python scripts that the instructions keep mentioning. Nothing is missing. The m5-onboard skill, which provisions M5Stack devices, ships in the cwc-makers plugin for reference, but its executable scripts and the `buddy/` app bundle live elsewhere, in a local clone of https://github.com/moremas/build-with-claude. The plugin's `/maker-setup` command creates that clone.

The working directory matters too. Every `scripts/*.py` invocation must be run from inside the clone's `onboard/` directory, so that `--apps buddy` resolves to the sibling `buddy/device/` payload, the folder of apps to install. From `onboard/`, the default command for a fresh Cardputer-Adv looks like this:

```
python3 scripts/onboard.py --apps buddy
```